**I launch campaigns all the time, and I'm tired of setting up our template and brand voice again for each one in Claude Cowork. Is there a better arrangement?**

Create a project from the parent folder. If each campaign lives in a subfolder such as `Campaigns / Spring-Launch`, make the project from `Campaigns`, the level above. The brief template and brand voice then stay attached as you move from one campaign to the next. This step is aimed at people who spin up campaigns regularly. For a single brief, giving Claude access to one working folder in the Claude desktop app is the basic setup.